Three kinds of help are on the wish list for a board-game publisher's rulebook agent: a proofreader referenced as simply as possible, an example-writer held at a tested version, and extra copies of the lead agent for drafting chapters in parallel. The developer assumes each needs a separate setting.

In Claude Managed Agents (beta), a single list covers them. The lead agent is the coordinator, and its roster, `subagents.predefined_agents` inside the `multiagent` block, accepts three entry shapes that can be mixed freely:

```python
multiagent={
    "type": "multiagent_20261001",
    "subagents": {
        "type": "enabled",
        "predefined_agents": [
            proofreader.id,
            {"type": "agent", "id": example_writer.id, "version": 4},
            {"type": "self"},
        ],
    },
}
```

The first entry in this Python example is a bare agent ID string, like `"agent_abc123"`, which references the latest version. The second is an agent reference, `{type: "agent", id, version?}`. The third lets the coordinator spawn copies of itself, and a roster may hold at most one `self` entry.